Halfway through a long task, a developer may see that the agent is heading toward the wrong deliverable. There is no need to wait for the run to finish, because Claude Managed Agents (beta) lets a session be interrupted or redirected while it is still running. The same mechanism carries the events a developer sends and the responses that stream back. Claude Platform calls it the session event stream.